# Delegation: the working model of Claude Cowork

Claude supports two different ways of working. A chat is collaborative: the user and Claude exchange prompts and replies, moving toward an answer together. Claude Cowork is built on delegation. The user describes a task, supplies context and tools, states what a good result looks like, and returns later to finished work.

The natural product of a delegated task is a deliverable. A document, a financial model, a research memo and a formatted report are all typical examples. Success has two parts: the output is the one that the user expected, and it arrives in the form that the user needed. An organization's enablement program, meaning the training and support around a rollout, has to move people from chatting to creating.

This difference is visible in usage data. The Claude Enterprise Analytics API, available only on the Enterprise plan, reports a per-user daily metric called dispatch turns. It measures autonomous background work and exists only for Claude Cowork.

Delegation also shapes how a rollout is judged. Three questions apply, and the answers should get better week over week:

1. **Are people using it?** Look at the gap between having access and having delegated a task.
2. **How deeply?** Find out whether users complete work or merely chat.
3. **Is it paying off?** Go beyond time saved and ask whether Cowork is being used for work that matters.